**What decides which storage the add-in gets**

Scheme, host, and port determine which browser storage Claude for M365 reads and writes; the add-in's ID, version, and display name play no part. This is the ordinary web rule, applied inside the embedded browser Office uses. A manifest works like a bookmark, and deleting a bookmark leaves a site's cookies in place. The address in question comes from the URL that Office finds in the manifest's `<SourceLocation>` element.